**We'd like agents to run in our own sandboxes rather than hosted ones. Is that possible with Claude Managed Agents via Google Cloud, and is there a catch?**

Self-hosted sandboxes are available in beta through Claude Models on Google Cloud (Anthropic managed), the Anthropic-run Claude API reached through your Google Cloud project. Before you plan around them, read the entries on memory stores and workers in the offering's "Features not supported" list, because they affect self-hosted sandboxes.

Claude Managed Agents on this offering includes sessions and these other beta features: agent configurations, async tools, cloud sandboxes, event deltas, GitHub access, memory stores, multiagent orchestration (dynamic workflows and session threads), outcomes, permission policies, scheduled deployments, session budgets and vaults.